**Configured triage and provisional triage compared**

The use-case-triage skill in the ai-governance-legal plugin, published in Anthropic's claude-for-legal repository, can run against a team's configured practice profile or, when an unconfigured user says "provisional", against generic defaults.

| | Configured | Provisional |
|---|---|---|
| Basis for classification | The team's use case registry and red lines | General AI governance principles, with no registry |
| Jurisdiction | The regulatory footprint set in the profile | US |
| Role and risk appetite | Tailored to the practice | Lawyer role, middle risk appetite |
| Special tag | No provisional tag | `[PROVISIONAL]` on the reviewer note and every finding block |

The standard workflow has a fixed order. A vague use case is clarified first, followed by the registry lookup, the red line check and the classification. The result lists the classification, the reasoning, a conditions table if the outcome is conditional, the governance tier and cross-plugin handoffs. A use case missing from the registry prompts a proposed registry update.

Provisional mode runs triage normally but swaps in the defaults, so there is no registered entry to match. It finishes with a note that the run was generic and recommends `/ai-governance-legal:cold-start-interview` for output calibrated to the user's own registry, jurisdiction and risk appetite.

The jurisdiction row matters because, according to the skill, AI rules vary materially by jurisdiction. An APPROVED classification under one regulatory footprint may be CONDITIONAL, or prohibited, under another. When a deployment touches a jurisdiction that the configured footprint does not include, the skill instructs Claude to say so and triage again instead of extending the earlier result by analogy.